**CLAUDE.md in Claude Code**

CLAUDE.md is a Markdown file that you add to the root of a project to give Claude Code persistent memory about that project. Claude Code reads it automatically each time you start a session, so you don't have to point Claude to it. The file works like an onboarding script for your codebase: it holds what Claude should know before it starts on a task.